**Should an image be extended to a multiple of 28 before upload?**

No. A developer who notices that 1307 px is not divisible by 28 should leave the 924x1307 image alone, because the Claude API rounds the canvas up to 924x1316 on its own. The added area goes only on the bottom and right, so the top-left origin and returned positions are unaffected. When scaling coordinates back to an original, the divisor remains 1307, never 1316. This automatic step, which every image receives whichever Claude model is called, is called padding.